**API-uploaded versions never wait for a scan**

An API-uploaded version of a Claude Enterprise plugin is not held back for its content scan. The scan runs in the background, and you read the version through the Plugins API to learn the result. When scanning is on and the upload becomes the served version, two things follow. Members lose the plugin until `content_scan` reads `completed` with `pass` or `warn`. Any wait is also canceled, so a version that was waiting for its scan is served only if someone chooses it.